**Applying `always_ask` to an existing agent on Amazon Bedrock**

`always_ask` is the permission policy under which each tool call waits for approval. Applying it to an existing agent in Claude Managed Agents on Amazon Bedrock (beta) starts with two steps. First, read the agent and update it with this policy on the toolset and on each per-tool `configs` entry that shows another policy:

```json
{"type": "always_ask"}
```

Second, read the agent back. If any entry still shows another policy, update the agent again with `always_ask` on that entry. Each update replaces `tools`, so both must include everything you want to keep.